**Q: I've been editing my Claude Code config by hand for a while. If I run `/auto-mode-setup` and like what it proposes, do I have to paste the result somewhere myself? Where does it go?**

No pasting is needed. When you accept the draft that `/auto-mode-setup` produces, Claude Code writes it to this file for you:

```
~/.claude/settings.json
```

The draft consists of `autoMode.environment` entries, which tell the auto mode classifier which repos, buckets, and domains you trust. The guided setup prepares them after reading your project and your recent sessions in it. Anthropic's Claude changelog notes that accepting the draft saves you from writing those entries by hand.